**Finding the ID and code of a refused billed request**

Every refused request in Claude Platform OAuth linked billing (beta) should leave two things in your logs: its complete `error.message` and its request ID. Where you find the ID depends on the Claude API endpoint. Calls to `/v1/chat/completions` carry it in `x-request-id`, apart from a `401` for an access token, and they come with no linked billing error code. Calls to `/v1/messages` carry it in `request-id`, and their specific code sits in the body at `error.details.error_code`.